`ToolError` is what a driver's hook code uses to turn down one of Claude's browser calls. It applies to the beta browser toolset in the Anthropic SDKs, inside an `execute` method that your driver subclass overrides. The keyword differs by language: Python code raises `ToolError`, and TypeScript code throws it. Either way the call is refused.

```python
class GuardedBrowser(MyBrowser):  # MyBrowser is your driver class
    def execute(self, context, name, input):
        # to refuse this call, raise ToolError
        return super().execute(context, name, input)
```